A backend developer loads Claude usage rows into a database, and one column keeps failing because the value arrives as an object rather than a number. The rows come from the Claude API's legacy endpoint `GET /v1/organizations/analytics/usage_report`, which requires a Claude Enterprise plan and the `read:analytics` scope.

The field is `cache_creation`, which reports the input tokens used for cache creation. It splits them into two fields, `ephemeral_1h_input_tokens` and `ephemeral_5m_input_tokens`:

```json
"cache_creation": {
  "ephemeral_1h_input_tokens": 0,
  "ephemeral_5m_input_tokens": 0
}
```

He can give each nested value its own numeric column. The neighboring fields `cache_read_input_tokens`, `uncached_input_tokens` and `output_tokens` are plain numbers at the top of the row. If the loader is ever rebuilt as a new integration, it should call `GET /v1/organizations/analytics/usage`.